**What does `allow_package_managers` actually open up?**

*Reviewing a colleague's Claude Managed Agents config, I see networking set to limited with this flag on. What can sandbox code reach because of it?*

With `limited` networking and `allow_package_managers` set to true, code running in the sandbox can reach public package registries and code hosts. The setting lives in the config of the environment, the Claude Managed Agents (beta) object that defines the sandbox where the agent runs. In Python, the config passed to `client.beta.environments.create` looks like this:

```python
config = {
    "type": "cloud",
    "networking": {"type": "limited", "allow_package_managers": True},
}
```

Web search and web fetch are a separate matter: under `limited` networking they follow the `allowed_hosts` list and return nothing when it has no hosts.